A resumption token is part of continuing a paused turn under Resumable Messages, which is in beta. When a request in Claude's Message Batches API enables the feature and its result has the stop reason `pause_turn`, the turn is continued in a later batch, and that follow-up sends the token together with the paused content. Resume promptly: the token can expire soon after the batch ends.